"Chatbot Setup - Complete Working Example" is a guide in the team-chat skill of the Zoom plugin, a partner-built Claude plugin for planning, building and debugging Zoom integrations. The plugin lives in the anthropics/knowledge-work-plugins GitHub repository, where the guide is the file `partner-built/zoom-plugin/skills/team-chat/examples/chatbot-setup.md`. It walks a developer through building a first interactive Zoom chatbot from scratch in Node.js, and it describes the code it provides as "complete, production-ready code."